Just after registering a new monitoring endpoint with his startup's Anthropic organization, Bram finds himself refreshing a dashboard and waiting for something to appear. He would rather check the setup on demand from his deploy script.

The Anthropic TypeScript SDK has a method for exactly this on telemetry destinations, the entries managed under `client.organization.telemetryDestinations`. The `test` method takes a single argument, the destination ID, with no params object:

```ts
const result = await client.organization.telemetryDestinations.test(destinationID);
```

The call sends POST /v1/organizations/telemetry_destinations/{destination_id}/test and returns a `TelemetryDestinationTestResponse`. Bram can run it on the SDK client `client` after `create({ ...params })` or after `update(destinationID, { ...params })` and inspect the response in his script.